**Marking missing data instead of guessing**

A sub-agent that reads one Apple earnings document may be asked for a figure that the document does not contain. One set of extraction instructions covers that case by having the sub-agent write "Not reported in this document." The same instructions forbid estimates and outside knowledge and confine the extraction to stated information. Claude Opus 5.5 wrote these rules for Claude Haiku 5.5 sub-agents, and they appear in the sample generated prompt of the Claude Cookbook recipe "Using Haiku as a sub-agent."